The retry policy for scheduled deployments (agents run at set times) on a self-hosted Claude Managed Agents server covers temporary errors such as a rate limit. The server tries the run again every 2 minutes and continues for up to an hour. One group is excluded: a schedule that runs more often than hourly receives no retries at all.